Claude enterprise search (Team and Enterprise plans) gives better results with four prompting habits. Name the sources, as in "Search Slack and Google Drive for discussions about the Q4 product launch." Use date ranges, as in "Summarize emails from last week about the budget review." Combine multiple sources in a single request. For thorough research, break a complex query into steps by asking Claude to search one source at a time and then synthesize the findings.